**`agent.thread_message_sent` on the primary stream, and its counterpart on the child**

`agent.thread_message_sent` says that the thread whose stream carries the event sent a message to another thread in a Claude Managed Agents (beta) session. On the primary stream it marks a task or follow-up from the primary thread's agent to a subagent, with `to_session_thread_id`, `to_agent_name` and `content`. The same delegated task appears on the child thread's own stream as `agent.thread_message_received`, since both event names describe direction from the point of view of the stream they are on.